**Q: Exact API call and model in the Claude Cookbook's simple ticket classifier?**

The guide "Classification with Claude" uses the Anthropic Python SDK and Claude Haiku 5.5, whose model ID is `claude-haiku-5-5`:

```python
import os
import anthropic

MODEL = "claude-haiku-5-5"
client = anthropic.Anthropic(api_key=os.getenv("ANTHROPIC_API_KEY"))

response = client.messages.create(
    messages=[{"role": "user", "content": prompt}],
    stop_sequences=["</category>"],
    max_tokens=4096,
    model=MODEL,
)
```

Four arguments are passed. `messages` holds a single user turn, where `prompt` contains the XML category definitions, the ticket, and a request for the label between category tags. `stop_sequences` ends the reply right after the label, `max_tokens` is 4096, and `model` selects Claude Haiku 5.5. The call omits `temperature`, `top_p`, and `top_k` because current Claude models, including this one, do not accept them.